**Q: I see two similarly named Office objects for connectors in the Claude platform's organization Analytics API. My reading is that one spans the Office products and the other covers just one product. Have I got that right?**

That reading is correct. Both objects report Office Agent activity metrics for a single connector on a given day, and they differ in scope. `AnalyticsConnectorOfficeMetrics` gives those metrics broken out by Office product. `AnalyticsConnectorOfficeProductMetrics` gives them within one Office product. The word `Product` in the second name marks the narrower object: it describes one connector, on one day, in one Office product.